**What does the boto3 function that fetches an AWS token for the Claude API look like?**

*I'm new to this. I know I need a "token provider" for Workload Identity Federation in Python, but not which arguments to give STS.*

A token provider is a function that returns an identity token as a string, which the Anthropic Python SDK exchanges for Claude API access. On AWS it asks STS for a signed token:

```python
import boto3


def get_sts_web_identity_token() -> str:
    sts = boto3.client("sts", region_name="us-east-1")
    resp = sts.get_web_identity_token(
        Audience=["https://api.anthropic.com"],
        SigningAlgorithm="RS256",
        DurationSeconds=300,
    )
    return resp["WebIdentityToken"]
```

`Audience` is a list holding `https://api.anthropic.com`, the signing algorithm is `RS256`, and the requested duration is 300 seconds. The token comes back under the `WebIdentityToken` key. The client is pinned to `us-east-1` because this operation exists only on regional STS endpoints.